Dana runs a small advisory practice, and a couple who might move their money to her firm has just sent over their account statements. Her analysts will build the full proposal, and she wants to pass them the account details in a consistent format.

Anthropic's Claude for Financial Advisors plugin, a set of ready-to-run workflows for Claude Cowork, has a document for this step. Its prospect-intake skill includes an analyst handoff template, an internal document for the analyst team building the full proposal for a prospect. In the GitHub repository anthropics/claude-for-financial-advisors, the file is at:

```
skills/prospect-intake/templates/analyst-handoff-template.md
```

The template lays out holdings account by account, lists data quality flags, and records where each figure came from. The plugin is a reference implementation that is not actively maintained or monitored, and it is provided AS IS, without warranty.